To bring up custom messaging between participants with the Zoom Video SDK on Web, an app imports `ZoomVideo` from `'@zoom/videosdk'` and calls `ZoomVideo.createClient()`. Initialization, joining and activating the command channel follow, and listeners for `command-channel-status` and `command-channel-message` come last. This is the sequence of `joinAndSetupCommandChannel`, the function in the Zoom plugin's example in Anthropic's knowledge-work-plugins repository, whose first steps are:

```javascript
async function joinAndSetupCommandChannel(topic, jwt, userName) {
    await client.init('en-US', 'Global', { patchJsMedia: true });
    await client.join(topic, jwt, userName);
    const cmdClient = client.getCommandClient();
    // listeners registered here
    return cmdClient;
}
```